# Why a system prompt rule can't guard a payment

Teams building on the Claude Messages API may be tempted to protect a risky tool with one sentence in the system prompt: "Only refund after the fraud check passes." With async tools, where a slow call first gets a `"running"` result and its outcome arrives later, that sentence leaves the decision to Claude's reading of tool results.

The difficulty is timing. Claude keeps working during a running call, so it can request a deploy, refund or payment while the approval or check is still undecided. The main safeguard is therefore the application's code, which does two jobs. It refuses the risky call until its own records show a pass, and it draws the step's values from its own records.

Compare two designs for the same tool:

| | Prompt-guarded | Code-guarded |
| --- | --- | --- |
| Input to `issue_refund` | Refund ID plus payee details | Only the refund's ID |
| Who judges approval | Claude, from tool results | The function, from its approval lookup |
| Call arrives with no approval | Nothing in code stops it | A result with `status: "failed"` |

In the code-guarded design, the function behind `issue_refund` looks for an approval of that specific refund and reports the failure when it finds none. Text planted in a ticket or an email can't get past that lookup.

Code checks still leave something open. If three refunds are approved, manipulated tool output can affect which one Claude issues and when. The same holds for a choice among values on a list that the application keeps.